**Which variant is best, and where the page learns it**

Marking the winning variant on an extra hillclimb dashboard looks like something to fill in from memory. In the `claude-api` skill's hillclimb workflow it is read from `_state.json` instead, the file that also records the split. Other figures come from the run's files too, namely `results.jsonl`, `errors.jsonl` and `vN/change.*`, and no value is entered by hand. The dashboard is made only after the report builder has run, and as a results page beside `report.html` it remains bound by all the rules that apply to any custom page.